# Prompt review: an anatomy study app request for Claude

A classmate shared this draft prompt for Claude and asked for feedback:

```text
Draw a human body and a brain and make them clickable. Here's my
five-line summary of the chapter. I'll study straight from whatever
the panels say.
```

**Comment 1: supply the illustrations.** Claude Academy's example for this kind of app tells Claude not to generate diagrams itself. It points to the npm package `@ebi-gene-expression-group/anatomogram`, whose SVG files hold accurate illustrations with UBERON ontology IDs already embedded. Replace the first sentence with the following:

```text
Build an interactive anatomy explorer using
@ebi-gene-expression-group/anatomogram from npm. Use
homo_sapiens.male.svg and homo_sapiens.brain.svg. Don't generate
diagrams yourself. Embed the SVGs directly into the HTML, with no
fetch requests.
```

**Comment 2: drop the summary.** Paste the whole chapter, and do the same with any lecture notes or syllabus that the app should cover. Claude's context window has room for substantial material, and complete sources let Claude extract structure and prioritize content more effectively than a condensed version does.

**Comment 3: verify before studying.** Accurate drawings do not vouch for the text beside them. The package contributes the illustrations, while Claude writes what the information panels say about function, clinical relevance and quick facts. Open a few structures, hold the panels against your textbook or lecture notes, flag anything that differs, and have Claude fix it.

**Comment 4: finish the brief.** The draft names a subject and one interaction but sets no aesthetic standard. A prompt like this works best as a design brief covering what you are learning, how you want to interact with it, the data source and the look you expect.